Having just decided that her students should do more of their own drafting, a transactional clinic supervisor named Ingrid wants to know what that choice will look like from a student's chair before anyone opens a case. The `/legal-clinic:build-guide` skill, in the legal-clinic plugin of Anthropic's claude-for-legal repository, covers this in its last step. After it writes the practice-area guide, it offers a test run of this command:

```
/legal-clinic:draft
```

The test run uses the pedagogy posture she configured. Pedagogy posture is the setting (assist, guide or teach) for how much the skills do and how much the student does. The purpose of the run is for the supervisor to see what a student sees. Ingrid accepts the offer, and if the result is not what she intended, she can edit the guide file directly or re-run the command.